# Measuring a request's size before creating a Message

A developer building on the Claude API may want to know how many tokens a request holds before asking Claude to respond. Suppose the request bundles a conversation with tool definitions, a few images and an attached document. All of these can be counted together, and no Message gets created in the process. The feature for this job is the Token Count API, which the beta API reference gives as `POST /v1/messages/count_tokens`.